Cleanup code that prunes old tool calls from a long Claude API conversation needs an exception. An async tool call that was still running during compaction at a token threshold shouldn't be edited or deleted, and its latest result stays unchanged with it in `messages`, spelled `Messages` in C# and Go. Add any further results as new blocks. Changing or pruning that call is among the causes of a thinking error containing `The block is bound to a different conversation`.